Sandbox pods in a test cluster sometimes start too slowly to pick up their job, and a DevOps engineer is about to write a script that resubmits lost work.

With `cma-dispatcher` from anthropics/anthropic-cli, the CMA work queue already redelivers it. A sandbox pod's `fetch` container calls `GET /work-item` on the dispatcher. The dispatcher acks the work item only after that call succeeds, and it stamps `anthropic.com/last-active` on the claim.

If the pod never asks within the handoff wait, the dispatcher drops its assignment and leaves the item for the queue to redeliver. The wait is set with `-handoff-wait` or `CMA_DISPATCHER_HANDOFF_WAIT` and defaults to `120s`. The poll's reclaim window is twice the handoff wait. When an item is redelivered while its pod still holds it, the dispatcher acks it at once.